**Q:** Nobody on my team typed anything, yet the agent picked up again mid-turn right after a workflow run ended. How come? We use Claude Managed Agents with async tools.

**A:** The notice that a workflow run ended counts as a message. In a session with async tools (beta, header `managed-agents-2026-04-01`), a message can come from you or from inside the session. The inside kinds are a subagent's reply, a follow-up from the primary thread, and that workflow notice. A message from either origin ends the agent's wait when it arrives.

It also explains why the turn carried on. A turn lasts until no script is open, unless a stop ends it, and a message that the agent reads before the turn ends continues that same turn.